A sales rep at a logistics software firm asks Claude to write a first message to an operations director. The company's go-to-market data shows nothing on her: no activity, no scores, no persona summary. The rep wonders what the message can be personalized with.

The compose-outreach skill in the Common Room plugin, a partner-built plugin in Anthropic's knowledge-work-plugins GitHub repository, covers this case. It tells Claude that when Common Room returns little on the target (no activity, no scores, no Spark summary), web search becomes the personalization source. Spark is the summary that gives a contact's persona, background and influence signals. The skill gives two searches:

```
"[company name]" funding OR acquisition OR launch OR announcement
"[contact full name]" "[company name]"
```

The first covers the last 30 days. The skill prefers public hooks under two weeks old that signal change, such as growth or a new role.